Reviewing telemetry one morning, a security analyst finds an event about a remote server with an unclear sandbox result. The developer who used that server from Claude Desktop over SSH says that no warning ever appeared on screen.

Both accounts are consistent. Claude Desktop 2.26454.0 or later asks Claude Code on the SSH host whether the sandbox from the organization's policy is turned on and running. When Claude Code gives no answer that Claude Desktop can read, the collector receives the `reason` `unknown`, and the session shows no message at all. In `/status`, the **Sandbox** row reads **Couldn't check**.

An unconfirmed sandbox doesn't stop the session, and shell commands can run outside it. To learn the real state, the analyst has someone open a session on that host and ask Claude to run the two commands documented under "Check that sandboxing works".